"I already spent three weeks on my outline. Why would I need anything else?" a second-year student asks her study partner before finals. The flashcards skill in the law-student plugin (anthropics/claude-for-legal) gives its own answer: "Outlines are for synthesis; flashcards are for memorization." It adds that the bar exam and most law school exams reward fast rule recall.

Her outline is therefore the raw material rather than a competitor. The skill generates cards from a student's outline, notes or casebook excerpts. It then drills those cards with light spacing, bringing them back at intervals, and keeps track of which rules have stuck and which have not. She starts it with `/law-student:flashcards` and the name of her subject.